**Q: Cutover is tomorrow: we're rerouting one customer away from Enterprise Frontier Safeguards. Any pre-flight checks, or can I just flip the routing?**

Do two things before you change the routing on Claude Platform.

First, check the rules for serving customers without Enterprise Frontier Safeguards (EFS). Rerouting doesn't guarantee that requests will be accepted, because the workspace without EFS can also refuse the customer's requests once their approval ends.

Second, find out whether the customer holds their own bucket. If they do, ask them before you move their traffic. The workspace without EFS won't use their bucket or key.

With both checks done, send the customer's requests through the new workspace.